A developer who manages agent definitions in Claude Managed Agents can do five things over HTTP. Making a new agent is a `POST` to `/v1/agents`. Seeing which agents exist is a `GET` on that same path. Reading a single agent's configuration takes a `GET` on `/v1/agents/{id}`, and changing it takes a `POST` to `/v1/agents/{id}`. Retiring an agent is done with a `POST` to `/v1/agents/{id}/archive`. These are the create, list, get, update and archive operations, and no delete operation exists for agents.